A solo developer's multi-agent tutoring app lives in a plain folder that has never been under version control, and he wants to start trimming its specialists. The single-agent-loop skill in Anthropic's anthropics/single-agent-loop-kit repository puts each change on its own branch or commit, and it covers his case. If the folder is not a git repository, Claude runs this first, with the person's okay, and commits the starting state:

```text
git init
```

The `single-loop/` folder is committed with it so that the plan travels with the code. Eval results and traces stay out of git unless the team wants them shared. If a repo ignores the `single-loop/` folder, the skill has Claude say so at the first check-in, one of the points where it stops and reports to the person.